**The life of a dynamic workflow run in a Claude Managed Agents session**

In Claude Managed Agents (beta, header `managed-agents-2026-04-01`), an agent with dynamic workflows can start a workflow run, which spreads many-piece work across session threads that the server creates. The run changes what the session's status events mean.

While a run is running, the session holds the status `running`. One exception exists: when no thread is working and one of them is waiting on your client, the session can emit `session.status_idle` with the stop reason `requires_action`. If the session has an outcome defined (set with `user.define_outcome`), evaluation of that outcome does not start during this period.

The run finishes with a `workflow_run.status_ended` event. The server then sends the agent an ending notice, and the agent takes a turn on it. No stream carries the notice itself, but the events of the agent's turn do appear. This turn can start the outcome evaluation, and the agent can also start another run in it. A run that ends because the session was archived or terminated follows a different path: there is no notice and no turn, and `session.status_terminated` comes next.

The session withholds any `session.status_idle` whose `stop_reason` is `end_turn` until the agent has read the notice. That makes the completion rule precise: the work is done at the first `end_turn` idle that arrives with no run open. Since the turn may have started a new run, the client checks its set of open runs again at that idle.

Other stop reasons carry no such guarantee. An idle with `requires_action`, `budget_reached` or `retries_exhausted` tells you nothing about whether the notice was read, so none of them marks completion.